Dmitri, a freelance translator, wants to look at a town council's annual report alongside Claude. The address he copied leads to a web page with a download button, and he is not sure it is the right thing to paste. He also has a client brochure saved on his laptop.

The `/pdf-viewer:open` command of the PDF Viewer plugin, in Anthropic's anthropics/knowledge-work-plugins repository, displays PDFs in an interactive viewer and supports three kinds of source. Local files can be given as paths or dragged and dropped into the working directory. Links to arXiv are accepted. Any direct HTTPS PDF URL also works, provided it is the PDF link itself and not a landing page.

Dmitri's address is a landing page, so he needs the link to the PDF file instead. For the brochure, he can give its path or drop it into his working directory.